**`strictKnownMarketplaces` and `blockedMarketplaces` in Claude Desktop**

`strictKnownMarketplaces` and `blockedMarketplaces` are lists that an admin can enter in the JSON on the **Claude Code** page of the Enterprise Admin Console. In Claude Desktop 20.24353.0 or later, they make the app refuse a plugin marketplace that the lists don't allow at the moment a user adds it. The lists don't remove a marketplace that the user added earlier. That marketplace's plugins keep working in the Claude tab, but Code sessions on the computer don't load them. In the Code tab, a computer's own managed settings can replace both lists.